An accountant keeps getting permission pop-ups when Claude Desktop on third-party (3P) looks something up through the built-in `websearch` server, although his administrator never set searches to `"ask"`.

Outside Auto mode, Claude Desktop also asks before a search in two cases. In the first, standing approvals are off because `mcpPersistentAlwaysAllowEnabled` is `false`, and the user can then allow searches for the rest of the task. In the second, the user chose to be asked by setting the tool to **Needs approval** on the **Permissions** tab of the server's page, under **Plugins > Your plugins > Show all**.

He can check that Permissions tab himself. Neither prompt appears if the administrator sets `web_search` to `"allow"` in the `toolPolicy` of the `websearch` entry in `managedMcpServers`:

```json
"toolPolicy": { "web_search": "allow" }
```